**Q: Which event names does Claude Desktop emit for the EDR sensor install in its VM, and how many per start?**

There are exactly two events for the endpoint detection and response (EDR) install, and Claude Desktop sends your OpenTelemetry collector at most one of them per virtual machine start:

- `lam_vm_edr_extension_install_completed`, severity `info`: the VM reported that the package's `install.sh` exited with code 0, and Claude Desktop accepted that report.
- `lam_vm_edr_extension_install_failed`, severity `error`: the run ended in any other way.

No other events exist for this feature. A failure cause that persists is reported again at every start, so a device with a lasting problem produces a new failed record on repeated starts rather than a single one.